Only messages that come from `https://applications.zoom.us` and carry a `type` field get processed by a host page following the Zoom plugin's pattern for Zoom Phone Smart Embed. Anything from a different origin is dropped by an early return, and so is any payload lacking `type`. These two guards open the `window` `message` listener in the Smart Embed bridge example, part of the plugin's phone skill in anthropics/knowledge-work-plugins.

```javascript
const ZOOM_ORIGIN = 'https://applications.zoom.us';
// inside the message listener:
if (event.origin !== ZOOM_ORIGIN) return;
const payload = event.data;
if (!payload?.type) return;
```